Five different buttons in a dog-boarding kennel's staff app pass a line of text to the same assistant. The developer wants one Go helper that turns a string into whatever the request expects, and needs to get its layers straight.

A text message for a Claude Managed Agents session nests two unions in the Anthropic Go SDK. A union is a struct in which one `Of...` field is set to pick the variant. The outer one, `anthropic.BetaManagedAgentsEventParamsUnion`, fills `Events` and uses `OfUserMessage`. The inner one, `anthropic.BetaManagedAgentsUserMessageEventParamsContentUnion`, fills that message's `Content` and uses `OfText`.

```go
func userText(s string) anthropic.BetaSessionEventSendParams {
    return anthropic.BetaSessionEventSendParams{
        Events: []anthropic.BetaManagedAgentsEventParamsUnion{{
            OfUserMessage: &anthropic.BetaManagedAgentsUserMessageEventParams{
                Content: []anthropic.BetaManagedAgentsUserMessageEventParamsContentUnion{{
                    OfText: &anthropic.BetaManagedAgentsTextBlockParam{Text: s},
                }},
            },
        }},
    }
}
```

Each button handler passes the helper's result as the last argument of `client.Beta.Sessions.Events.Send`.